Fixing every unmet requirement and then trying again is the standard repair when a program from Anthropic is not working for a Claude Console workspace. The requirements to check appear in the Qualifications panel, which an organization Admin reaches from the workspace through "Manage" and then "Programs." This procedure is the answer to a workspace that shows as inactive for a program.